Two developers at Aisha's media agency add the same Claude Code plugin catalog. One names the GitHub repository and succeeds. The other pastes a clone address and is blocked.

Aisha's policy uses `strictKnownMarketplaces`, the managed allowlist of plugin marketplace sources, and it compares values exactly. An entry for `your-org/your-marketplace` doesn't cover a `git` URL that clones the same repository. Small differences in a URL also count: a trailing slash, a `.git` suffix, or `ssh://` in place of `https://` makes a different value.

When developers add a marketplace from more than one source, the administrator adds an entry for each source:

```json
{
  "strictKnownMarketplaces": [
    { "source": "github", "repo": "your-org/your-marketplace" },
    { "source": "git", "url": "https://github.com/your-org/your-marketplace.git" }
  ]
}
```